The token graph for a wedding-planning app stepped upward on the day its vendor-quote parser moved from Claude Haiku 4.5 to Claude Haiku 5.5. The developer compared prompts from before and after, suspecting duplicated text, and found them identical.

The difference is the tokenizer, the component that divides text into the tokens that get counted. Claude Haiku 5.5 uses the newer tokenizer that Claude 4.7 and later models share. With it, a given passage counts as approximately 30 percent more tokens than on Claude Haiku 4.5, so a caterer's quote that measured 1,000 tokens now measures roughly 1,300.

There is no bug to fix, but token alerts and size limits tuned on Claude Haiku 4.5 need recalculating. Prompt length also sets Claude Haiku 5.5's price tier, with higher rates for prompts over 100,000 tokens.